A pushed authorization request is one of three variations on Step 1 of Sign in with Claude (Claude Platform, beta), the step that sends the user to Claude. It keeps the authorization URL's values out of the browser at the cost of an extra request from the back end. The second variation is asking for a refresh token, for apps that need a new ID token later. The third is starting from a form instead of a link, for users already logged in to the product who are adding Claude as a login.